Priya, a graduate student, has fixed a small bug in Anthropic's Rust client library and is about to send her first patch. She wonders whether there is legal paperwork before the maintainers can take it.

There is one step. Before Anthropic can accept a contribution to the Anthropic SDK for Rust, in the GitHub repository anthropics/anthropic-sdk-rust, the contributor must sign the Contributor License Agreement, or CLA, whose text is the file `CLA.md`. The signing happens on GitHub itself: when Priya opens her first pull request, the CLA bot prompts her with a comment, and she signs by replying to that comment.

The requirement applies once per contributor. If Priya sends a second or third pull request to the Anthropic SDK for Rust, she does not have to sign again.